# Why a migration can run twice on an SSH host

A migration or a delete on a remote host can end up partly finished, still running out of Claude Desktop's view, or started a second time by Claude. All three outcomes are possible when the Claude Code engine of an SSH remote session ends while such a command is in progress. The repeat comes from Claude Desktop's ability to continue a turn by itself: it starts a new engine on the host and tells Claude to continue, and Claude may then rerun the command that was interrupted.